Downloading a skill version with `GET /v1/skills/{skill_id}/versions/{version}/content` is unavailable on Microsoft Foundry, and a Foundry deployment must be Hosted on Anthropic to use Skills at all. Within those limits, Agent Skills, Claude's folders of instructions, scripts, and resources, are stable on Foundry. They are also stable on Claude Models on Google Cloud (Anthropic managed), Claude Platform on AWS, and the Claude API. Access requires credentials, either for the Claude API or for a Skills-offering cloud platform.